**Agent invocation and skill reference patterns**

Agent invocation and skill reference are the two patterns by which a Claude Code plugin command calls on other plugin components, according to the examples in the plugin-dev plugin's command-development skill. Both are written as plain prose in the command body. Agent invocation delegates complex tasks to a plugin agent:

```markdown
Launch the [agent-name] agent for [task description].
```

Skill reference draws on a plugin skill for specialized knowledge:

```markdown
Use the [skill-name] skill to ensure [requirements].
```